Henrik is a finance analyst supporting a software company's sales department. He must show what the department gained from its AI spending, and his draft spreadsheet has a single column for hours saved. The sales VP says that leaves too much out.

Anthropic's guide "Building an AI-native revenue organization," announced in a September 15, 2026 article, explains how to measure ROI (return on investment) for Claude in sales using three groups: efficiency, expansion and new capabilities. Efficiency is therefore only one of three categories in Anthropic's framework. The accompanying article makes a related point about Cyera, where drafting outreach with a skill built from top performers' best work is called "a quality improvement as much as a time saving." Henrik can rebuild his spreadsheet with three headings, one each for efficiency, expansion and new capabilities.